**Null fields in a retrieved memory version on Amazon Bedrock**

A successful Retrieve a Memory Version call in the beta Claude API on Amazon Bedrock can return a memory version (one recorded change to a memory) whose `path`, `content`, `content_sha256`, and `content_size_bytes` are all `null`. That is how a redacted version comes back, since redaction does not make the request fail. A `null` `content` alone does not settle the matter: the endpoint's example response shows `content` as `null` with `path` populated. The field to inspect for redaction is `redacted_at`.